HIPAA readiness and a zero data retention (ZDR) arrangement don't combine in the Claude Console flow on Claude Models on Google Cloud (Anthropic managed): the Console lets you enable HIPAA readiness only for an organization without ZDR. Where ZDR is in place, set up a separate organization in another Google Cloud project. That organization needs active negotiated pricing with Anthropic as well. Once HIPAA readiness is enabled for it, the configuration is permanent.